A developer at a solar-panel installer wants to confirm two things about a vendor container before it goes near the job-quoting server: who signed it, and where it came from.

For an MCP tunnel in Claude Enterprise, cosign 3 or later answers both. `cosign verify` checks the signature, and `cosign verify-attestation --type slsaprovenance1` checks the provenance. Both take the same identity flags and a reference by digest.

```bash
set -- \
  --certificate-identity-regexp '^https://github\.com/anthropics/(mcp-gateway|tunnel)/\.github/workflows/publish\.yml@refs/heads/main$' \
  --certificate-oidc-issuer https://token.actions.githubusercontent.com
REF=us-docker.pkg.dev/anthropic-public-registry/images/tunnel-client@<client-digest>
cosign verify "$@" "$REF" > /dev/null &&
  cosign verify-attestation --type slsaprovenance1 "$@" "$REF" > /dev/null &&
  echo "Verified $REF"
```

She runs the same pair for the Helm chart and for `tunnel-gateway`, taking each digest from the MCP tunnel releases page. If the signing identity changes, that page gives the new value for `--certificate-identity-regexp`.